"Can I just type what I want to know about my team?" Devon, an HR generalist at a logistics firm, asked this after a week of last-minute requests from managers. His company uses Justworks, and he spends his day working in Claude.

According to its listing in the Claude marketplace, the Justworks Official MCP Server lets users ask questions in plain language, run reports and pull team data within Claude. The listing says team data can be pulled "instantly", and it describes the intended audience directly: "Built for HR professionals who need their tools to work where they already are." Devon fits that description. He would connect his Justworks account through the listing, then phrase a question in ordinary words, such as asking for a report or for data about his team.